Three new suppliers signed contracts this month, and a procurement coordinator has their paperwork in a folder. One of them runs scans for security weaknesses. He asks a colleague whether Sprinto's plugin for Claude has tools for recording suppliers like these.

It does. The Sprinto plugin, found in the Claude marketplace, helps authorized organization users manage vendors, and its tool list includes:

```
action__ADD_VENDORS
action__ADD_VENDOR_DOCUMENTS
action__ADD_VULNERABILITY_SCANNING_PROVIDERS
```

The first name refers to adding vendors, the second to adding vendor documents such as his folder of paperwork, and the third to adding vulnerability scanning providers. His colleague adds the caution printed on the listing: use plugins only from developers you trust, since Anthropic does not control which tools developers make available.